# The Four Agents in DataHub Skills Compared

DataHub Skills, a DataHub toolkit plugin in the Claude marketplace, includes four agents, and its listing assigns each a separate job.

| Agent | Works on | What it does |
|---|---|---|
| connector-researcher | Source systems for a connector | Gathers documentation, finds similar connectors, identifies entity mappings, assesses implementation complexity |
| connector-validator | Validation scripts provided to it | Runs them, analyzes the output, reports results |
| comment-resolution-checker | Review comments on a pull request (PR) | Fetches the comments and classifies them by type |
| metadata-searcher | The DataHub catalog | Executes search, browse and lineage operations, retrieves entity metadata |

The two agents with "connector" in their names differ in method. The connector-researcher investigates the system that a connector is being developed for. The connector-validator executes scripts for verification steps, among them extraction verification, capability checks and code quality gates.

Timing sets the comment-resolution-checker apart. It is meant for the point before a re-review, when someone needs to establish whether the PR author has genuinely addressed the earlier comments.

The metadata-searcher works on behalf of skills. Both datahub-search and datahub-lineage delegate their catalog queries to it, and it hands back structured results.